# How to pick an attachment terminus and write the PK note in Binder Gauntlet

Binder Gauntlet is a Claude Code skill in the GitHub repository anthropics/life-sciences for designing and checking de novo miniprotein binders. Its developability-checks reference gives Claude a procedure for deciding where a tag or fusion partner goes and for recording what the chosen format means for pharmacokinetics (PK).

1. **Measure both ends.** For the first 3 and the last 3 residues of the binder, compute relative SASA (solvent-accessible surface area). For the same residues, find the minimum distance to any atom of the target in the complex model.
2. **Recommend a terminus.** Choose the end that is exposed and sits ≥ 15–20 Å from the interface. That end is the proposed site for a His or Strep tag, an Fc, an albumin-binding domain or PEG.
3. **Report a failure openly.** When neither end meets both conditions, state it. The finding alters how the protein can be produced and how its half-life can be extended.
4. **Name the intended use.** The options are bare binder, Fc fusion, albumin-binder fusion, multimer and imaging tracer.
5. **Give the half-life class the format implies.** The reference lists three classes. A bare binder below 30–50 kDa is subject to renal filtration and persists for minutes to hours. An albumin-binding format persists for days. An Fc format persists for days to weeks.
6. **Keep the note tied to format.** Claude is told not to claim a PK profile derived from the sequence.

Steps 1 to 3 need the designed or re-predicted complex model, since the distances are taken to target atoms. Steps 4 to 6 depend on the intended format.